Without subagents, Claude cannot spawn separate agents to run a new skill's test cases, so parts of how a skill gets tested have to be adapted on Claude.ai, which lacks them. What survives intact is the overall cycle of drafting the skill, testing it, reviewing the results, improving it and repeating. This split between an unchanged loop and altered mechanics is how the skill-creator skill, from the anthropics/claude-plugins-official repository, opens its "Claude.ai-specific instructions".